**Q: We're a two-person nonprofit. Can we even get a Team plan, and do nonprofit plans come with weaker models?**

A two-person organization qualifies. In the year leading up to October 26, 2026, Anthropic lowered the minimum for its Claude Team plan so that organizations with as few as two people could sign up. During that same year it expanded nonprofit plans to offer the same models as its standard Team and Enterprise plans, so you are not getting a reduced lineup. Anthropic also added Claude Code to nonprofit plans at no additional cost. Anthropic described these changes as the result of a year of working directly with nonprofits.